Someone who has an Anthropic API key but no VoyageAI API key can still build the Claude Cookbook's insurance support ticket classifier. The embeddings used for similarity search come pre-computed, so the VoyageAI key is marked optional. What remains necessary, besides the Anthropic key, is Python version 3.11 or later, basic familiarity with the language, and an understanding of classification problems. These are the stated prerequisites of "Classification with Claude", the guide published on May 19, 2024.